**Decision Guide: Where to Put `maxEffortLevel` in Claude Code Settings**

Claude Code's `maxEffortLevel` setting lets an admin cap the effort level, the level that users choose when working in Claude Code. Anthropic's changelog gives two locations for the setting. Three questions cover the choices involved.

**1. Should the cap be tied to a particular model?**

- If the cap is not meant for one specific model, place `maxEffortLevel` at the top level of the settings.
- If the cap belongs to a specific model, set `maxEffortLevel` for that model under `modelSettings`, where it is configured per model.

**2. Does the choice of provider affect whether the cap works?**

It does not. Anthropic states that once `maxEffortLevel` is set, it applies on every provider. Amazon Bedrock, Google Cloud and Microsoft Foundry are named explicitly as included. The decision between the top level and `modelSettings` concerns models, while provider coverage is the same for both placements.

**3. Is the goal an upper limit or a fixed level?**

`maxEffortLevel` is an upper limit. It works as a ceiling on the effort level, and the changelog notes that "Users can still pick a lower level." An admin who sets it restricts how high the effort level can go but does not force everyone onto the capped value. This holds whether the setting sits at the top level or under `modelSettings` for a single model.